**We haven't settled on AWS or Google Cloud yet. Does that choice limit access to Claude Managed Agents, and is it a stable release anywhere?**

You can reach it from either cloud, and it is a beta feature on every platform that offers it. Claude Managed Agents, Anthropic's managed infrastructure for running agent loops, is available in beta on four platforms:

- Claude API
- Amazon Bedrock
- Claude Platform on AWS
- Claude Models on Google Cloud (Anthropic managed)

Its beta header is `managed-agents-2026-04-01`.

AWS appears twice, as Amazon Bedrock and as Claude Platform on AWS. Bedrock carries a caveat: parts of the standard guidance for migrating an existing agent don't apply there as written. If you pick Bedrock, read the Claude Managed Agents for Amazon Bedrock guidance before you port any code.